**Does zero data retention cover scheduled deployments? I assumed sessions vanish once a run finishes. What about HIPAA?**

Sessions don't vanish. In Claude Managed Agents (beta), which includes scheduled deployments, a session is a stateful resource and its transcript persists until you delete it. Managed Agents is not eligible for zero data retention (ZDR), with one exception: self-hosted Managed Agents under Legacy ZDR. It is not eligible for HIPAA either, and that status covers every Managed Agents sub-feature, so agents started on a cron schedule fall under it too. The endpoints that these data handling terms apply to are `/v1/agents`, `/v1/sessions`, and `/v1/environments`.